**Q: Everyone says to add env vars to a "saved local environment" in Claude Desktop's Code tab, but I have nothing like that. My environment picker sits above the prompt box, if that matters.**

It matters. When a new session shows the environment above the prompt box instead of under it, you have the earlier layout of the Code tab, and that layout has no saved local environments.

Use the local environment editor to set variables for local sessions. Hover over **Local** in the selector, click the gear icon, enter one `KEY=value` pair per line, and click **Save changes**. Local sessions get those variables, although a value that Desktop sets itself can replace yours.